**My understanding is that OAuth scopes are additive, so requesting `offline_access` for an existing Linked billing customer just extends their current connection. Correct?**

No. In Linked billing, a beta feature of Claude Platform OAuth, a connection is the link between a customer's Claude organization and one of your user profiles. When that customer is already linked and your app adds `offline_access` to the scope, Claude Platform makes a new connection, and the new one replaces the earlier one. The old connection isn't extended.

Handle that approval like any other: run the code exchange and store the connection ID and OAuth tokens it returns. The full scope to request is `billing:attribution offline_access`, and it works only if **Offline access** is turned on for your app.